# The life of one Claude Tag Bundle Domain

This sequence follows a single Bundle Domain through the beta Claude Tag organization API. A Bundle Domain is a rule on a Bundle that allows or blocks requests in the sessions that can use that Bundle.

**Creation.** An administrator allows a named host with `POST /v1/organizations/claude_tag/bundles/{bundle_id}/domains`. With the defaults, only `GET`, `HEAD`, and `OPTIONS` are covered, and other methods that only the environment allowed are stopped.

**A timeout.** The request times out, so the administrator sends it again, which is permitted after a timeout or a 5xx error. The retry returns 409, meaning the Bundle Domain was stored.

**Inspection.** List Bundle Domains, `GET /v1/organizations/claude_tag/bundles/{bundle_id}/domains`, shows the hosts the Bundle allows or blocks, with the newest first by `created_at`. Get Bundle Domain, `GET /v1/organizations/claude_tag/bundles/{bundle_id}/domains/{domain_id}`, fetches just this one.

**A change.** The administrator edits the rule with Update Bundle Domain:

```
POST /v1/organizations/claude_tag/bundles/{bundle_id}/domains/{domain_id}
```

The identifier stays the same. Any field omitted from the update keeps its value, including fields nested inside `match`. Later the administrator changes `action`, and that update must carry `ports`, `methods`, and `path_patterns` as well.

**Deletion.** Finally the rule is removed with `DELETE /v1/organizations/claude_tag/bundles/{bundle_id}/domains/{domain_id}`. From then on, the requests it used to allow or block are decided by whatever else covers them.